**If I set a Claude Managed Agents permission policy to `auto`, does that just mean every tool call goes through?**

No, `auto` doesn't approve everything. Under this policy, added on September 10, 2026, the server evaluates each agent or MCP tool call and takes one of three actions: it runs the call, denies it, or pauses for your approval. Your application still needs a way to answer the calls that pause. To see what happened with a given call, read the `agent.tool_use` and `agent.mcp_tool_use` events. They report how the call was evaluated in an `evaluation` field, which appears alongside `evaluated_permission`.